**`target` and `oauth_scope` in the `azure-inference-worker` rule**

`target` names what an Anthropic federation rule maps a matching token to. In the example rule for an Azure Kubernetes Service (AKS) pod, `azure-inference-worker`, `target.type` is `"service_account"` and `target.service_account_id` is an `svac_...` ID. The rule refers to its issuer with an `fdis_...` ID and its workspace with a `wrkspc_...` ID, and it sets `oauth_scope` to `workspace:developer`. This excerpt omits the other fields:

```json
{
  "name": "azure-inference-worker",
  "issuer_id": "fdis_...",
  "target": {
    "type": "service_account",
    "service_account_id": "svac_..."
  },
  "workspace_id": "wrkspc_...",
  "oauth_scope": "workspace:developer"
}
```